**Empty charts in a remote HTML preview: checking the notice**

Charts or tables that stay blank in an SSH or WSL HTML preview in Claude Desktop's Code tab are explained by the notice above the Browser pane preview; if it was dismissed, open the file again to see it. When its text says scripts don't run, work through three steps in order. Update Desktop, since versions earlier than v4.23118.0 didn't run scripts in these previews, and open the file once more. Restart Desktop if the message survives the update. Finally, contact your administrator, because the organization may have scripts turned off.